**Questions from a new Claude administrator**

*Where do I sign in to manage things?* For API development you have a Claude Console organization, administered in the Claude Console at platform.claude.com/settings/organization. For use of Claude apps like claude.ai you have a Claude Enterprise organization, administered at claude.ai/admin-settings, the Organization settings area.

*Do both kinds report usage in the same place?* No. Enterprise administrators see how people use Claude in the Analytics dashboard (claude.ai/analytics). Console administrators read consumption on the Usage page (platform.claude.com/spending/api-usage) and spending on the Cost page (platform.claude.com/spending/cost).

*Can one API team get its own budget?* In a Console organization, yes. Besides the default workspace that always exists, you can add a workspace for that team and give it separate spend limits, rate limits, and members.

*How do custom roles work in Claude Enterprise?* Through groups, which link members to custom roles and belong to the parent organization, the container for linked organizations. Each member also has one organization role, such as user, organization owner, or primary owner.

*Is data residency the same as zero data retention?* They answer different questions for a Console organization. Residency governs location, both of inference and of stored data. Retention is about how long Anthropic keeps data, and zero data retention is part of that topic.

*What reads audit records?* The Compliance API does. In a Console organization, a Console Admin API key can read activity records with it, provided the key was created after the API was turned on.